A freelance developer has downloaded an example project, opened a terminal, and wants to start the test run. He is unsure which credentials it expects and which folder to be in.

For the classification evaluation in Anthropic's claude-cookbooks repository, two environment variables must be defined before the run: `ANTHROPIC_API_KEY` and `VOYAGE_API_KEY`. Both are required. He navigates to the `evaluation` directory and sets them, replacing the placeholder with each real key:

```
export ANTHROPIC_API_KEY=YOUR_API_KEY
export VOYAGE_API_KEY=YOUR_API_KEY
```

Then, from that same `evaluation` directory, he starts Promptfoo, the tool that calls the API and stores the results:

```
npx promptfoo@latest eval
```

That directory already contains the initialized `promptfooconfig.yaml` file, which orchestrates the evaluation. His machine also needs node.js and npm installed.